Print on Demand Listings for Etsy, a plugin in the Claude marketplace, is made of one connector and five skills. The connector is Makebox, which connects to `mcp.makebox.ai`. The skills are `check-design-rights`, `check-pod-products`, `find-pod-keywords`, `write-many-pod-listings` and `write-pod-listing`. In these names, "pod" stands for print on demand.